Luis, a backend engineer, has a prompt full of hand-written directions explaining how Claude should construct a spreadsheet file, and he sends it with every request. His token counts are higher than he would like. Claude Skills are the alternative: he selects Anthropic's ready-made Skill for the file format and uses the prompt to describe the content he wants.

The Claude Cookbook notebook "Claude Skills for financial applications" (October 15, 2025), which uses `claude-sonnet-5-5` with Anthropic Python SDK 2.0.0 or later, states that Skills use about 90% fewer tokens than manual instructions. The Excel Skill is selected with this entry:

```python
[{"type": "anthropic", "skill_id": "xlsx", "version": "latest"}]
```

`pptx` and `pdf` are the IDs for PowerPoint and PDF. The 90% figure is approximate, so Luis can check his own workload by reading `usage.input_tokens` and `usage.output_tokens` on each response.